**I'm new here and was asked to separate ZDR-eligible customers from the rest. Can a developer set that up alone, and what's the layout?**

You need an organization admin. On the Claude API, Claude Platform on AWS, and Claude Models on Google Cloud (Anthropic managed), the admin creates one workspace for each traffic group. The admin then turns on 30-day retention for the workspace serving end customers who aren't eligible for zero data retention (ZDR).

Neither group belongs in the Default Workspace. On the Claude API, every user whose organization role allows API access can use it.

One warning applies to the 30-day workspace: if your Business Associate Agreement (BAA) covers protected health information (PHI) only when you use ZDR, don't send PHI through it.